After granting an automation account access to a workspace, Sofia's provisioning tool at an online retailer should log what was granted. She needs to know what comes back so that she can write the parser.

The Claude API's Add Workspace To Service Account endpoint, `POST /v1/organizations/service_accounts/{service_account_id}/workspaces`, answers with a `ServiceAccountWorkspaceMember` object. Its `type` is `"service_account_workspace_member"`. The other fields are `created_by_actor_id`, `implicit`, `service_account_id` (a tagged ID of the form `svac_...`), `workspace_id` (a tagged ID of the form `wrkspc_...`) and `workspace_role`. A 200 response has this shape, with placeholder values:

```json
{
  "created_by_actor_id": "created_by_actor_id",
  "implicit": true,
  "service_account_id": "service_account_id",
  "type": "service_account_workspace_member",
  "workspace_id": "workspace_id",
  "workspace_role": "workspace_admin"
}
```

Sofia's parser must allow null in two places: `created_by_actor_id` is a string or null, and `implicit` is a boolean or null.